More than 70 blockchains and exchanges can supply transactions to the crypto accounting software Breezing, by the count given in its Claude marketplace listing. Getting that activity into Xero, QuickBooks Online or Bexio as journals is the end point of the process. Along the way, the listing says, Breezing prices the imported transactions in the user's base currency and works out both cost basis and net gain or loss.